**Q: If I give the Learning Commons Knowledge Graph a broad code like `2.OA`, I'd guess it returns the whole family of standards under it. Is that how it works?**

Yes. As described in the `k12-lesson-plan-creation` skill in anthropics/k12-teacher-skills, a code search with the tool `find_standard_statement` is a prefix match, so it finds the code itself and everything beneath it. The call has this shape:

```
find_standard_statement(code=<code>, academicSubject="<subject>")
```

A parent code such as `2.OA` returns `2.OA` plus all `2.OA.*` standards. A leaf code such as `3.NF.A.1` returns just that one standard. The skill uses this search when a code is named in the source lesson or by the teacher.